The Default Workspace on Claude Platform is usable by every service account and by every user whose organization role allows API access, on top of any other workspace they have been added to. Custom Skills (Agent Skills that you upload) are open to all keys with access to their workspace. Skills that must remain separate therefore belong in a workspace of their own, reached only with API keys scoped to that workspace.